**What's inside `enforcement_actions` on a Claude Platform user profile?**

It lists the open restrictions and bans that Anthropic has placed on the profile, and it's empty when there are none. An entry looks like this:

```json
{
  "type": "restriction",
  "id": "enac_011CZkZEq4TnWb7xLfRgPm2v",
  "reason": "fraud_or_abuse",
  "action": null,
  "opened_at": "2026-10-02T19:30:00Z",
  "expires_at": null
}
```

* `type` is `restriction` or `ban`.
* `id` identifies the action and starts with `enac_`.
* `reason` gives the cause for which Anthropic opened it.
* `action` describes what the end customer can do to clear it, and it's always `null`.
* `opened_at` is when Anthropic opened it.
* `expires_at` is when it ends by itself, or `null` if it has no end date, as in this example.